Writing tool use by hand on Claude Platform means catching each tool call from Claude, returning its result, and keeping the conversation up to date across requests. Developers who would rather not maintain that code can hand it to an SDK helper that automates the agentic loop, wraps errors, and supplies type safety. That helper is called the tool runner, and Anthropic's SDKs offer it in beta.